**Service principal and role assignment when reusing an Azure key for Claude CMEK**

The service principal step and the role assignment step stay in the procedure even when you reuse an existing Azure Key Vault key as a customer-managed encryption key (CMEK) for Claude. The first creates `anthropic-cmek-client-us` in your Entra tenant:

```bash
az ad sp create --id 8635ae1a-3e5d-44e8-a4ed-e0f614466f87
```

The second assigns it Key Vault Crypto Service Encryption User on the key. Adding the organization tag to the existing key stands in for key creation only.